Anthropic's frontend-design skill, a set of custom instructions for Claude shown in its November 19, 2025 article on creating Skills, tells Claude to pick an extreme tone for an interface. As inspiration it offers brutally minimal, maximalist chaos, retro-futuristic, organic/natural, luxury/refined, playful/toy-like, editorial/magazine, brutalist/raw, art deco/geometric, soft/pastel and industrial/utilitarian. The skill does not rank loud styles above quiet ones. It states that bold maximalism and refined minimalism both work, because "the key is intentionality, not intensity."